Microsoft Clarity Skills - Automations.app is a plugin listed in the Claude marketplace. Automations.app made it, and it bundles 14 practical Microsoft Clarity Agent Skills into one package that a user can add to Claude. The marketplace files the plugin under two categories, Product and Websites. Among its skills are clarity-click-heatmaps, clarity-audit-brief and clarity-ga4-comparison.